**Retries that masquerade as a slow model**

A call to the Claude API fails with a transient error, the eval runner sleeps, retries and succeeds. Timing the whole sequence charges the failed attempt and the wait to the model. Across many cases, the variant that met more such errors appears slower for reasons unrelated to its speed. The model-latency column avoids this by measuring the final successful request alone, with retries and backoff excluded.